A risk level on a scale of 1 to 5 is attached to a project's biological assumptions and, in a separate list, to its technical assumptions when Claude follows the Intuition Pumps skill in Anthropic's bio-research plugin. The same page distinguishes what has to remain constant, called fixed parameters, from what is free to adapt, called floating parameters. Both records appear on Page 2 of the skill's Problem Ideation Document.